# The SubagentStart hook in Claude Code

`SubagentStart` is a Claude Code hook event, a point in the session where your own handlers run automatically. Three situations trigger it. The first is Claude spawning a subagent with the Agent tool. The second is Claude resuming a subagent. The third is an in-process teammate in an agent team handling a new message, which fires the event for every message. One subagent can therefore cause several runs of the same hook.

The hook's JSON input adds two fields to the common input fields. `agent_id` uniquely identifies the subagent, for example `agent-abc123`. `agent_type` is the agent name that the hook's matcher filters on, for example `Explore`.

A `SubagentStart` hook has no power to prevent the subagent from being created. Its influence is on what the subagent knows at the outset: the hook can return `additionalContext`, a string that Claude Code places in the subagent's context at the start of its conversation, ahead of the first prompt.

```json
{
  "hookSpecificOutput": {
    "hookEventName": "SubagentStart",
    "additionalContext": "Follow security guidelines for this task"
  }
}
```

Repeated runs don't pile up copies of this text. On a later run for the same subagent, Claude Code injects the returned context only when the subagent's context no longer holds the copy from an earlier run. Auto-compaction can discard that copy, and once it has, the context from the next run is injected again. A hook that returns the same string every time needs no logic of its own to avoid duplicates.